**The three-word threshold in tap mode**

The three-word threshold decides what Claude Code does after the second tap in tap mode, the voice dictation mode where one tap starts recording and another stops it. Claude Code inserts the transcript in every case. With three words or more, it also submits the prompt automatically. With fewer words, the text stays in the prompt unsubmitted, so an accidental tap does not send a stray word. Japanese transcripts are counted by individual words as well. Shell mode is an exception from Claude Code v2.1.333: there the transcript waits for `Enter`.